The on-call engineer for a video-transcoding service sees failed requests in the logs whenever a finished render is reported back to Claude. Each failure quotes `` `tool_result` blocks must come before other content ``, and she wonders whether Claude read the render output and rejected it.

Claude never saw the request. In the Claude Messages API, this error is a 400 `invalid_request_error`, and the API returns it before it calls Claude. It concerns async tools, where a call first gets a running result and later gets further results, called late results. The render report is such a late result, and some text or an image sits ahead of it.

The thing to inspect is the order of blocks in `messages`. Most async tool error messages start with the path of the offending block or field: `messages.2.content.0`, for example, means the first block of the third message.